**Zoom Events: updating a ticket needs `zoom_events:update:ticket`, right?**

No. The granular OAuth scopes reference in the Zoom plugin for Claude, part of Anthropic's knowledge-work-plugins repository, lists Update ticket under `zoom_events:write:ticket`, the same scope as Create tickets. The five Zoom Events Tickets endpoints map as follows:

| Endpoint | Scope |
|---|---|
| Create tickets | `zoom_events:write:ticket` |
| Update ticket | `zoom_events:write:ticket` |
| Get a ticket | `zoom_events:read:ticket` |
| List tickets | `zoom_events:read:list_tickets` |
| Delete a ticket | `zoom_events:delete:ticket` |

Every one of these scopes also appears with an `:admin` variant, such as `zoom_events:write:ticket:admin`. Getting a single ticket and listing tickets use different read scopes.